**I'm building a lookup table from source identity to IAM role for our EFS bucket. What goes in it for ingest, read, maintenance, media-erasure and verify?**

A source identity is the `sts:SourceIdentity` value that Anthropic sets when it assumes a role. The Enterprise Frontier Safeguards (EFS) template for a customer-held Amazon S3 bucket names roles `anthropic-efs-${RoleDigest}-<suffix>` and maps them like this:

| Source identity | Role suffix |
|---|---|
| `anthropic-efs-ingest` | `-ingest` |
| `anthropic-efs-read` | `-read` |
| `anthropic-efs-verify` | `-verify` |
| `anthropic-efs-purge` | `-media-erasure` |
| `anthropic-efs-maint-manifest` | `-maintenance` |
| `anthropic-efs-maint-rewrite` | `-maintenance` |
| `anthropic-efs-maint-reclaim` | `-maintenance` |
| `anthropic-efs-maint-backstop` | `-maintenance` |

Deriving the role from the string works for the first three rows only. Media-erasure breaks the pattern with `anthropic-efs-purge`, and maintenance accepts four different values.